**Q: Copied the restore command for self-hosted Claude Managed Agents, but I have no file called `cma-backup.agekey`. What is it, and what else gets replaced?**

That name stands in for your backup key, which was created together with the backup when the database was backed up. The decryption part of the restore commands looks like this:

```bash
age -d -i cma-backup.agekey cma_server-<old-version>.dump.age
```

Replace `cma-backup.agekey` with the path of your real backup key, and replace `cma_server-<old-version>.dump.age` with the path of your real backup. You need both files to restore. The command that decrypts the backup is the `age` encryption tool (https://age-encryption.org), and it must be version 1.4.0 or later, so check your installed version before you begin.